**`custom_id` and `result` on Message Batches results**

`custom_id` and `result` are two fields on every item yielded by `client.beta.messages.batches.results(batch_id)`, the Anthropic Python SDK method (in the `beta` namespace) for reading Message Batches API output. The `custom_id` repeats the identifier you assigned to the request when you created the batch, such as `question-0`. The `result` object has a `type` that reports the outcome of that one request.

```python
import anthropic

client = anthropic.Anthropic()
for result in client.beta.messages.batches.results(batch_id):
    print(f"\nResult for {result.custom_id}:")
    print(f"Status: {result.result.type}")
```